When choosing where to store something in Claude, it helps to ask whether it is a procedure or a growing body of context. A method that repeats the same way each time, like a fixed report format, points to a skill, which Claude applies automatically. Documents and conversations that pile up as the work continues, like those of a research effort, point to a Project. Work that has both, for instance an ongoing campaign that must follow brand guidelines, calls for a Project and a skill in combination.